**How AI shortens the path from vulnerability to exploit**

A vulnerability is a flaw in software, and an exploit is a working attack that takes advantage of it. The time between the two is the window in which defenders can act. Anthropic's guide "Zero Trust for AI agents" argues that this window is closing. In its account, frontier AI models are compressing the timeline between vulnerability and exploit from months to hours, and the marginal cost of doing so is measured in dollars.

The guide sets this against the older model of perimeter-based defense, in which security is concentrated at the boundary of an organization's systems. Its position is that perimeter-based cybersecurity defenses can't keep up with modern threats, and that the threats themselves are accelerating.

Both sides gain from the new tools, according to Anthropic. Defenders who adopt frontier AI tools find bugs sooner and fix them sooner. Attackers speed up as well, and they have two ways to do it. They can adopt the same tools, or they can simply wait for defenders to release patches and then reverse-engineer those patches into exploits. On the second route, the defender's own fix supplies the material for the attack.

Anthropic rejects the idea that this is a problem for later. "This is not a future concern," the guide states, and the reason it gives is that models can already find serious vulnerabilities that traditional tooling and human reviewers have missed for years.